# Following one request: what happens on the data side of a Claude call through Microsoft Foundry

Picture an application sending a single prompt to Claude through Microsoft Foundry. Four data handling facts attach to that request.

**First, the hosting option.** The deployment is either Hosted on Azure or Hosted on Anthropic. Anthropic's data use terms govern the call in both cases. Legacy zero data retention (Legacy ZDR), one of Anthropic's data handling arrangements, can also be requested under both options by eligible customers, and Anthropic has to approve the request.

**Second, the account details that travel with it.** Microsoft passes Anthropic identifiers for the Azure account on this call and on every other Foundry call. Those identifiers include the tenant, the subscription and the Foundry resource that received the request.

**Third, the retention configuration.** What Anthropic keeps from the call depends on settings that Anthropic configures separately for each Azure subscription. To learn what is set for the subscription behind this request, the customer contacts the Anthropic account team or the Microsoft seller. Either contact is suitable.

**Fourth, the contracts.** Terms from two companies apply. On Anthropic's side, the data use terms are in the Commercial Terms of Service (https://www.anthropic.com/legal/commercial-terms) and the Data Processing Addendum (https://www.anthropic.com/legal/data-processing-addendum). A customer that negotiated an agreement with Anthropic reads that agreement in their place, provided it covers Foundry. On Microsoft's side, Microsoft's terms apply to the customer's use of Foundry as well.